**A research preview that picked up Claude Opus 5**

Not every Claude Platform update for Claude Opus 5 (`claude-opus-5`) came on its launch day of July 24, 2026. One feature gained support for the model on August 1, 2026. It carried research preview status at that point, which a developer should keep in mind when reading about the change. That feature is Dreams.